A front-end developer named Tomás has adjusted a chart in the Claude Quickstarts project that analyzes financial data through chat with interactive visualization. The repository holds several separate projects, and he wants reviewers to see at once which one he touched.

In anthropics/claude-quickstarts, the pull request template (`.github/pull_request_template.md`) handles this with a section titled Quickstart. A quickstart is one of the repository's starter projects built on the Claude API, and the section lists four checkboxes:

```markdown
## Quickstart
- [ ] Computer Use Demo
- [ ] Customer Support Agent
- [ ] Financial Data Analyst
- [ ] N/A
```

Tomás ticks Financial Data Analyst, since his chart belongs to that project. Three named projects appear in the list, and N/A is the fourth and last option.